**If my first appeal to Anthropic's plugin directory doesn't work, I can just rewrite it and send another, right?**

No. Each decision, whether it refuses a version or rejects a submission, can be appealed once, so put your whole argument into that one statement. The appeal comes from a member who can edit the plugin.

There may also be a time limit. When a deadline exists, the plugin's page in the developer portal at claude.ai/directory/manage displays it, so check there before you start drafting. If that page doesn't offer **Appeal this decision** at all, contact Anthropic about the submission.